ChartMogul's plugin in the Claude marketplace includes tools for churn, cohorts and subscribers: `churn_summary`, `churned_subscribers`, `cohorts`, `cohorts_summary`, `customer_count` and `free_and_paid_subscriber_movements`. It also lists two reference tools, `cfl_reference` and `cfl_reference_for_plan_filters`. These eight tools are part of ChartMogul's MCP server, which the listing describes as serving subscription analytics and customer data to AI assistants.